**`CLAUDE_CODE_DISABLE_POLICY_SKILLS` in Claude Code**

`CLAUDE_CODE_DISABLE_POLICY_SKILLS` is a Claude Code environment variable that concerns skills an operator has provisioned for a whole machine. When its value is `1`, Claude Code skips loading skills from the system-wide managed skills directory. The variable is useful in container sessions and CI sessions that should run without those operator-provisioned skills. On macOS, Linux or WSL, export it before launching:

```bash
export CLAUDE_CODE_DISABLE_POLICY_SKILLS=1
claude
```